Wen, a student building an investing dashboard, has a function that fetches share prices and no idea how to tell Claude that the function exists.

In the Claude Messages API, she describes it as a client tool, meaning a tool that her own code runs, in the `tools` array of a `POST /v1/messages` request. A definition has three main parts. The `name` identifies the tool. The `description` is optional but strongly recommended. The `input_schema` is a JSON schema for the `input` that the model will produce in `tool_use` blocks.

```json
[
  {
    "name": "get_stock_price",
    "description": "Get the current stock price for a given ticker symbol.",
    "input_schema": {
      "type": "object",
      "properties": {
        "ticker": {
          "type": "string",
          "description": "The stock ticker symbol, e.g. AAPL for Apple Inc."
        }
      },
      "required": ["ticker"]
    }
  }
]
```

Wen's function stays in her code; the request carries only this definition of it.